`"agent.message"` is the string to compare against when reading the `Type` of a beta Managed Agents agent message event under Claude API version `2026-10-21`. C# SDK v13 removed the single-member enum that v12 code used:

```csharp
// v12
if (message.Type.Value() == BetaManagedAgentsAgentMessageEventType.AgentMessage) { }

// v13
if (message.Type.GetString() == "agent.message") { }
```

Responses in Go SDK v2 are compared with the string as well. To tell the variants of a C# union apart, continue with `TryPick*`, `Switch`, and `Match`, which did not change.